**Worked example: testing procure-to-pay controls for one quarter**

Suppose a tester uses the sox-testing skill from the finance plugin in Anthropic's knowledge-work-plugins repository to test purchasing and accounts payable controls for the fourth quarter of 2024. Following the skill's usage line, the request is:

```
/sox p2p 2024-Q4
```

The skill tells Claude to provide its Procure to Pay template, which contains these steps:

1. Verify purchase order approval and authorization limits
2. Confirm three-way match (PO, receipt, invoice)
3. Test vendor master data change controls
4. Verify payment approval and segregation of duties
5. Test duplicate payment prevention controls

For step 2, the tester compares the purchase order with the receipt and the invoice. Imagine that this comparison was not performed for some sampled items. The skill defines a Deficiency as a case where a control does not allow management or employees to prevent or detect misstatements on a timely basis. To assess the finding, it says to consider the likelihood of misstatement, the magnitude of potential misstatement, and whether compensating controls exist.

The skill's last step lists what Claude should hand over: a control matrix for the selected area, sample selections with the methodology documented, testing workpaper templates with test steps already filled in, and a template for documenting results. Because this example has exceptions, the fifth item, a deficiency evaluation framework, also applies. The sixth item is suggested remediation actions for any deficiencies noted. None of this is audit or legal advice, and the skill says qualified financial professionals should review the workpapers before use in audit documentation.